"What did that test run cost, and were any listings cut short?" The developer of a real-estate listing writer can answer neither question. His service wraps Claude's streamed output and passes along only text chunks, so the test script sees words and nothing else.

Three fields are missing: `model`, `usage` and `stop_reason`. A streaming proxy or wrapper around Claude may not surface them, and without them an eval report cannot derive cost or flag truncation. The fix is a small additive change: include the three fields in the wrapper's final event, leaving the rest of the stream as it is. The eval runner, the script that sends each test case through the app, can then record them per case, giving the report what it needs for cost figures and truncation flags.